# Forum answer: "My Java class with a map field throws, but my colleague's Python version runs"

Neither version works, and the Java SDK is simply telling you sooner. This answer concerns structured outputs on the Claude API, which constrain JSON to a schema. Some rules and limits differ on Claude 5.5 and earlier models.

The underlying rule is that every object needs `additionalProperties` set to `false`. Claude is therefore limited to keys the schema spells out, whether in `properties` or as fields of the class or schema passed to the SDK. A map, dictionary, or record type spells out none.

The SDKs react differently. Java and Ruby raise an error. Python (for a `dict` field) and TypeScript (for `z.record()`) send an object with empty `properties`. The API accepts that, just as it accepts an object with `properties` missing, but Claude can return nothing except `{}` there. Ask your colleague to inspect the field, and it will be empty.

You said the field holds the tags on a recipe, such as cuisine or difficulty. The replacement depends on one question: can you name the tags today?

**If you can,** declare each as a field. Your colleague would use a nested Pydantic model, and a TypeScript developer would use `z.object()`.

**If you can't,** turn the map into a list in which every entry has a `key` and a `value`:

```json
{
  "type": "array",
  "items": {
    "type": "object",
    "properties": {
      "key": { "type": "string" },
      "value": { "type": "string" }
    },
    "required": ["key", "value"],
    "additionalProperties": false
  }
}
```

The tag names are now string values, so the schema lists only two keys. An entry looks like `{"key": "cuisine", "value": "Thai"}`, and your own code can fold the entries back into a map.